**"Bring what you can" for users who already have a Claude Enterprise account**

"Bring what you can" moves data from a personal Claude account into an organization's workspace when the organization claims its email domain for Claude Enterprise. The option remains open to a user who has both a personal account on that domain and an existing Enterprise account. Bringing data requires a seat in the organization. The option is unavailable when the organization has turned on HIPAA readiness or customer-managed encryption keys (CMEK), and a completed move can't be undone.